**What does month-end-prep do when it can't reach one of my data sources? Estimate?**

It does not estimate. The month-end-prep skill in Anthropic's Small Business plugin gives Claude the rule "Never invent a number." When a source can't be read, Claude is told to name it as unavailable, and the close packet (the month-end document the skill produces) has to say so. Shopify payouts show how this works. If the payout read fails because the connector's scopes exclude Shopify Payments, the payout-to-bank reconciliation either uses a payout report the owner exports from Shopify or is listed as not reconciled this month, and Claude has to say which of the two happened.